**We're on Claude Models on Google Cloud (Anthropic managed). Which Enterprise Frontier Safeguards data has to land in our own bucket?**

Sealed Safety Data, Transcripts, and Safety Cases all do. On Claude Models on Google Cloud (Anthropic managed), Enterprise Frontier Safeguards (EFS, in beta) requires customer-owned storage for each of them. Customer-owned storage means a bucket in your own cloud account instead of Anthropic-managed storage.

For reference, Sealed Safety Data is prompts, responses, and model reasoning encrypted in Anthropic's format. A Transcript is a readable copy of a prompt and response, and Safety Cases are items your team reviews. This rule is stricter than the one on Claude Platform, where your bucket is required for Sealed Safety Data but optional for Transcripts and Safety Cases.